**Questions and answers: how directories behave under srt's Windows profile grant**

The Anthropic Sandbox Runtime (srt) offers, in its Windows alpha, a profile read grant covering a list of tool directories. Some are granted whole with one inheriting entry, while others have their children granted one by one.

*If a tool adds files to a directory granted whole, can the sandbox read them?*
Yes, at once, without any further step.

*What about a directory whose children are granted individually?*
Anything created or replaced directly inside it afterwards is unreadable until the grant runs again. A replaced `node.exe` in `Programs\nodejs`, a fresh shim in `%LOCALAPPDATA%\pnpm` and a newly installed tool under `%LOCALAPPDATA%\Programs` all fall in this group.

*Which commands refresh it?*
`/sandbox install`, `windows-install`, `grantWindowsProfileRead()` or `srt-win profile grant`. All sandbox sessions must be closed beforehand.

*Will `initialize()` catch the change?*
No. It repeats the grant only when the recorded state is outdated or incomplete, and a grant lacking new items still counts as current.

*Does a brand-new directory become readable after a refresh?*
Not if the list does not name it; such a directory is never readable through the grant.

*Why can a sandboxed command list an application folder that is not on the list?*
Each child of `%LOCALAPPDATA%` and of `%LOCALAPPDATA%\Microsoft` acts as a container, listed or not. An application may keep an embedded browser profile there, and the deny on that exclusion must be reachable. The names of files and folders directly inside can be listed, but their contents cannot be read.